**Review comments: configuration for a coding agent on Claude Opus 4.8**

The change under review runs a coding agent on Claude Opus 4.8 through the Claude API. It sets effort, the parameter that trades intelligence against tokens, speed, and cost, to `low`. The author reports that the agent rarely calls its tools and reasons shallowly about complex bugs, and proposes adding this line to the prompt:

```text
This task involves multistep reasoning. Think carefully through the problem before responding.
```

**Comment 1: change effort before the prompt.** That line is the right tool when latency requires staying at `low`. This agent has no such requirement. When Claude Opus 4.8 reasons shallowly on complex problems, the fix is to move to `high` or `xhigh` instead of prompting around it. Stopping at `medium` may not settle it: for under-thinking on hard workloads there, raising effort is again the first lever.

**Comment 2: effort also affects tool calls.** Claude Opus 4.8 tends to prefer reasoning to tool calls, which usually produces better results. Both `high` and `xhigh` show substantially more tool usage in coding and agentic search.

**Comment 3: explain the tools if usage stays low.** The prompt can tell Claude Opus 4.8 explicitly when each tool applies and how to use it properly.

**Comment 4: test `max` before adopting it.** The author asked about going straight to the top level. On Claude Opus 4.8, `max` can improve performance in some use cases, so test it on the intelligence-demanding bugs. Watch for overthinking and for diminishing returns on the extra tokens.